**`--aws-sigv4` in the Create Session curl call (Amazon Bedrock)**

The `--aws-sigv4` option makes curl sign a request with AWS SigV4, and it is how Anthropic's example authenticates to Create Session, the beta Managed Agents endpoint `POST /anthropic/v1/sessions` on Amazon Bedrock. Its value is `aws:amz:$AWS_REGION:bedrock`. Two more arguments go with it: `--user` passes the access key ID and the secret access key joined by a colon, and the `x-amz-security-token` header passes the session token.

```bash
--aws-sigv4 "aws:amz:$AWS_REGION:bedrock" \
--user "$AWS_ACCESS_KEY_ID:$AWS_SECRET_ACCESS_KEY" \
-H "x-amz-security-token: $AWS_SESSION_TOKEN"
```